**Questions and answers: data handling for dreams in Claude Managed Agents**

*What is the feature in question?*
A dream is a background job in which Claude reads an existing memory store and past session transcripts, then produces a separate, cleaned-up memory store. It is in research preview, runs on select models, and is reached on the Claude API by way of the Managed Agents API.

*Does zero data retention cover dreams?*
No. Zero data retention (ZDR) does not apply to dreams, with a single exception: self-hosted Managed Agents under Legacy ZDR.

*How long do session transcripts stay around?*
Until you delete them. A session is a stateful resource, so its transcript persists after the work ends. The session that runs a dream's own pipeline is archived rather than deleted when the dream reaches a terminal state, which leaves that transcript available too.

*Can an input transcript be deleted at any moment?*
Timing matters. Deleting an input session while its dream is `pending` or `running` makes the dream fail with `input_session_unavailable`.

*Are dreams HIPAA eligible?*
They are not, and the status is not particular to dreams. HIPAA ineligibility extends to every Managed Agents sub-feature. The self-hosted Legacy ZDR exception is stated for ZDR only.

*Which endpoints carry this status?*
Both the ZDR and the HIPAA status are listed against three endpoints: `/v1/agents`, `/v1/sessions` and `/v1/environments`.